**Checklist: applying feature ratings under Enterprise Frontier Safeguards ZDR**

Enterprise Frontier Safeguards zero data retention (EFS ZDR) is a data handling arrangement for the Claude API that is in beta. Work through these checks before treating a workload as covered by it.

1. **Confirm the host.** For EFS ZDR, Anthropic's feature eligibility tables speak only for `api.anthropic.com`. Don't extend their EFS ratings to traffic that goes elsewhere.

2. **Confirm the timing.** The arrangement applies once your setup takes effect, not earlier.

3. **Read "not stored" precisely.** Under EFS ZDR the phrase means that Anthropic doesn't store the data. Sealed Safety Data is sent to storage that you own.

4. **List the features marked "Yes (qualified)".** These store neither your prompts nor Claude's outputs. Each one does hold a bounded technical artifact for a short time because it can't function otherwise. Look up the artifact in the table's Details column.

5. **List the features marked "No".** The Files API (`/v1/files`) and the MCP connector (`mcp_servers` on `/v1/messages`) are examples. Data handled by such a feature is outside your arrangement and follows the retention policy documented for that feature. Files, for example, are retained until they are explicitly deleted or reach their configured expiration.

6. **Enforce the "No" list yourself.** Under both EFS ZDR and legacy ZDR, the API can't be relied on to block these features, unless the Details column says otherwise. Batch processing is a feature whose Details entry does add a rule: under EFS ZDR, the Batch API refuses new batches for some organizations.

7. **Keep protected health information out.** It must not be sent to a workspace that uses EFS.